`enforceAvailableModels` is the managed setting that keeps Claude Code's availability fallback on the `availableModels` allowlist. It matters on Amazon Bedrock, Google Cloud's Agent Platform, and Microsoft Foundry, where that fallback can choose a replacement model outside a prefix-matched allowlist. A prefix-matched list uses entries such as `claude-sonnet-4-5` that also match longer IDs extending them. Set it in managed settings in addition to `availableModels`.